# Checklist: the estimated cost looks wrong in Claude Desktop on 3P

Claude Desktop on 3P (third-party) can show an estimated cost on its Usage page. Since version 1.37937.0, three managed-configuration keys govern it: `inferenceModelPricingEnabled` ("Show estimated cost"), `inferenceModelPricingMultiplier` ("Price multiplier"), and `inferenceModelPricing` ("Model pricing"). Match what you see to a case below.

**No estimate appears, although rates are configured.**
Setting a multiplier or per-model rates does not switch the feature on. Those two keys only adjust the estimate, and the app ignores them as long as the boolean `inferenceModelPricingEnabled` is off. Set it to `true`.

**The figure is higher than what the organization pays.**
The starting basis is Anthropic list price, and the amount is in USD. To reflect other terms, set a multiplier between 0 and 1 or give per-model rates.

```json
{
  "inferenceModelPricingEnabled": true,
  "inferenceModelPricingMultiplier": 0.85
}
```

This example reports 85% of the price.

**The total is too low, or one model contributes nothing.**
Look at that model's ID. When the app cannot match an ID to a Claude model, as with an opaque gateway alias, it omits that ID from the estimate. Adding an `inferenceModelPricing` entry whose `name` is the alias gives it a rate and brings it into the total.

**Edits to the pricing keys do not show up as expected.**
Inspect Claude Code's managed settings for `modelPricing`. Where it is present, it takes priority over the enabling key, the multiplier, and the per-model rates, all three.